**When a new key helps and when it doesn't**

A key issued for a parent organization can't read Claude Academy enrollments, and the remedy is a key made in claude.ai inside the specific organization you're querying. Where HIPAA readiness is enabled, no key change helps, because the Admin API endpoint `GET /v1/organizations/academy/enrollments` is unavailable to that organization. Look into both possibilities before settling on one, as they surface as the same 404 error.